**Worked example: capturing an agent ID in a shell script with `ant`**

The goal is to create an agent with the Anthropic CLI (`ant`), store its ID in a variable and fetch the agent again. Agents are a beta resource, so the commands begin with `beta:agents`.

```sh
AGENT_ID=$(ant beta:agents create --name "My Agent" --model '{id: claude-sonnet-5-6}' \
  --transform id -r)

ant beta:agents retrieve --agent-id "$AGENT_ID" --format json
```

In the first command, `--transform id` runs the GJSON path `id` over the response and selects that one field. The ID is a string, and `-r`, short for `--raw-output`, prints a string result with no surrounding quotes, as jq's raw mode does. Together the two flags are the way to get a scalar value into a shell variable.

The second command states `--format json` because a retrieve at a terminal would otherwise open `explore`, the interactive TUI.

A failed request returns an error response, which has a separate pair of controls. `--format-error` accepts the same choices as `--format`, and `--transform-error` takes a GJSON path just as `--transform` does. This version prints failures as YAML:

```sh
AGENT_ID=$(ant beta:agents create --name "My Agent" --model '{id: claude-sonnet-5-6}' \
  --transform id -r --format-error yaml)
```

With `ant` 2.7.0 or later, the `-r` already on the command would also strip quotes from a string selected through `--transform-error`. To send these requests to another API host, add `--base-url` followed by that host.